**Q: Why does Enterprise Frontier Safeguards keep showing up when all we want is ZDR for our customers?**

A: Because the end-customer application for zero data retention (ZDR) on Claude Platform touches it on both sides. On yours, Anthropic must approve your company for Enterprise Frontier Safeguards, so apply if you aren't approved. You aren't required to set it up, and an admin can accept the Platform Zero Data Retention terms while that approval is still outstanding. On the customer's side, the form they complete is the Enterprise Frontier Safeguards application, found under **Programs** in the Verification Portal. They fill in that application even if ZDR is the only thing they need.